Workload Identity Federation with Google Cloud turns the Google-signed identity token of a workload's attached service account into a short-lived access token for the Claude API. Two setup steps come first: registering the Google issuer with Anthropic, and binding the Google service account to an Anthropic service account. The issuer is `https://accounts.google.com`, and Anthropic validates its tokens directly through standard OpenID Connect (OIDC) discovery, with no extra configuration in Google Cloud.